More throughput from an existing Input Tokens Per Minute (ITPM) limit became possible for Claude 3.7 Sonnet users on the Anthropic API as of March 13, 2025. From that announcement on, tokens read from the prompt cache, where developers store reusable context between calls, were no longer counted toward ITPM for that model. Nothing changed on the output side, where the Output Tokens Per Minute (OTPM) limit stayed as it was. Anthropic named this change cache-aware rate limits.